`voyageai.Client` is the Python client that creates embeddings, meaning vector representations of text, in the March 2024 Claude Cookbook tutorial on RAG with Claude and MongoDB. It is constructed with the `VOYAGE_API_KEY` secret from Google Colab. Its `embed` method is called with the model `voyage-large-2` and `input_type="document"`, and the tutorial returns the first item of the result's `embeddings` attribute.

```python
import voyageai

vo = voyageai.Client(api_key=userdata.get("VOYAGE_API_KEY"))

def get_embedding(text: str) -> list[float]:
    if not text.strip():
        print("Attempted to get embedding for empty text.")
        return []
    embedding = vo.embed(text, model="voyage-large-2", input_type="document")
    return embedding.embeddings[0]
```